**Which part of a sign-off the organization's own key covers**

An engineer at a company that sells spreadsheet add-ons is drawing a diagram of her team's tools. Her organization supplies its own encryption key, and she is about to label its whole security sign-off record in claude.ai as encrypted with that key.

The setting is customer-managed encryption keys (CMEK), and the record is an attestation on the Security posture page in claude.ai. CMEK treats its two parts differently:

| Part | Under CMEK |
| --- | --- |
| Comment (the written answer) | Stored, encrypted with the organization's key |
| Fields (including control, value, dates, attesting account) | Stored, not encrypted with that key |

Her label belongs on the comment only. One timing condition applies: a comment saved before the key takes effect stays under Anthropic's key.